A `tool_used: Skill` grader, used in an eval case for `claude plugin eval`, lets you measure how often a skill triggers in Claude Code. It applies to skills that ship in a plugin. `claude plugin eval` runs prompts in isolated sessions and scores them with graders. Write an eval case that uses this grader, then run it after every change to the skill's description. You get a measure across realistic prompts instead of testing them one at a time.

```bash
claude plugin eval
```